**Q: My engineering director wants some number showing whether Claude Code is paying off for our developers. We're on Claude Enterprise. Is there anything built in, or do I have to work it out in a spreadsheet?**

Claude Enterprise analytics has something built in. Anthropic added two Claude Code tabs, a value tab and a usage tab. The value tab is the one that addresses your director's question: it estimates productivity lift, cost per commit, and annual value. Anthropic describes these three figures as estimates, so present them that way when you pass them along. The tabs arrived with the other new Enterprise cost controls, including usage and cost by group and user and spend alerts.